**What's the accepted way to get past type errors for undocumented fields?**

*Two red squiggles in my editor: one on an option I pass to `client.messages.create`, one on a property I read from the result. Neither is in the types.*

A single comment handles both cases in the Anthropic TypeScript SDK: `// @ts-expect-error`. For the request, put it on the line above the undocumented parameter:

```typescript
client.messages.create({
  // ...
  // @ts-expect-error baz is not yet public
  baz: "undocumented option"
});
```

For the response, use the same comment where you access the property on the response object, or cast that object to the type you need. Both approaches work because the SDK doesn't validate the request against its type at runtime and leaves extra response properties in place. Some calls, such as `DELETE` requests, drop extra parameters silently even though the code compiles.